A QA lead notices that the pipeline is green, yet a test she wrote last week appears nowhere in today's results. She reports it as "tests not running" and asks how anyone could confirm it.

The silent-skip check in the example test-failures reference of Anthropic's On-Call Kit applies to exactly that report. The method is to diff the set of tests executed on the last good build against the set executed on the current build. If the executed set has shrunk while the pipeline remains green, the reference classifies the problem as a skip or filter bug, not a test bug. That directs the investigation toward whatever selects tests to run and away from the test code. This is the third of four first checks in the file, which is a worked example with fictional content for teams to replace.